The Primary owner at a crossword-puzzle app company has decided to pause the organization's security review screen in claude.ai but cannot find a toggle for it.

The control is on the Security posture page itself, which opens under the heading **Security Center**. At the end of the page's header row is an actions menu, and the item to choose there is **Turn off Security Center**. Only an Owner, a Primary owner, or a member whose custom role has **Owner access** can turn the page off and on.

Two effects last for as long as the page stays off. Every member who can see the page gets no results and sees the message **Security Center is off**. The Compliance API's Security posture endpoint also returns 404 for the organization, which will break any script of the company's that expects results from it.